Shoppers on a used-car dealer's site chat with an assistant about trade-ins, often pasting long service histories. To keep requests small, the developer's code replaces those old pasted messages with a one-line note once the conversation moves on. The code also returns the model's `thinking` blocks with each new request.

On Claude Haiku 5.5 these two habits conflict. Changing earlier turns invalidates the thinking blocks, a breaking change from Claude Haiku 4.5. An application that sends thinking blocks back must keep the conversation append-only: new turns go on the end, and turns already sent stay exactly as they were.

The dealer's code should therefore leave the pasted histories untouched. If part of the aim is to cut input tokens, Claude Haiku 5.5 keeps all earlier thinking blocks in context, and thinking block clearing is the feature that removes older ones.